**Q: I'm new to Zoom's API. What permissions does an app ask for if it wants to work with groups?**

Those permissions are OAuth scopes, and Zoom's classic set has three in its Group category. The Zoom plugin for Claude lists them in its classic scopes reference (anthropics/knowledge-work-plugins repository) with these descriptions:

- `group:read:admin`: "View groups"
- `group:write:admin`: "View and manage groups"
- `group:master`: "View and manage sub account's groups"

The first is for viewing only. The second adds management, such as creating or deleting a group. The third is the scope for groups that belong to a sub account. Contact groups and Zoom Team Chat Groups are listed separately, under the IM Group category, with scope names that begin `contact_group` and `imgroup`.